**The part before `@` when installing a Claude Code plugin**

In a plugin id like `my-plugin@my-marketplace`, the text ahead of `@` comes from the marketplace, not from the plugin's manifest. It's the `name` field of the plugin's entry in the Claude Code `marketplace.json`. If the entry says `my-plugin` and the plugin's `plugin.json` uses another `name`, users still type `my-plugin`. The first character has to be a letter or digit, and the rest are limited to letters, digits, dots, underscores, and hyphens. Anything else fails `claude plugin validate`, as Claude Code can't install it.